**Q: I keep a running list of every way AI has messed up on me, and it's getting long. Is memorizing all of these really how people get good at this?**

Not according to Claude Academy's AI Capabilities and Limitations course. It teaches that fluent AI use doesn't come from memorizing every failure mode, meaning every specific way an output can go wrong. What you want instead is a small, clear model of the machine that you can hold in your head. When something goes wrong, that model lets you recognize which kind of wrong you are looking at, and then you respond accordingly. So the next time an output disappoints you, identify the kind of failure first and let that decide your fix.